On a Claude Managed Agents stream with `agent.message` previews (event deltas, beta) enabled, the events for each model request in a normally completing turn keep a fixed order. `span.model_request_start` comes first and `span.model_request_end` comes last. Between them are the `event_start` announcement, then the `event_delta` text fragments, then the buffered `agent.message`. Ahead of all model requests, the turn itself begins with one event, `session.status_running`.